**Q: Clearing old tool results is lossless, right? I want to use it on my Claude API agent, which works from uploads and from an API whose responses are ephemeral.**

Tool-result clearing is lossless only as long as the tool is re-callable. It drops old results from context on the basis that they can be fetched again. Uploads and ephemeral API responses aren't easily re-fetchable, so that condition doesn't hold for your agent.

For results like these, choose compaction over clearing as the first thing to try. Compaction replaces earlier turns with a summary, and the summarizer prompt (default or custom) determines what survives. It is still lossy, so watch the summary's fidelity on those specific results: read the summaries and confirm that the details you need from the uploads and API responses made it through.